Changing Claude Code from a code assistant into a general assistant is a significant role change, and Anthropic points to one method for it. That method overwrites the default system prompt when the session starts, stays untouched by compaction, and comes with a high context cost. It is the output style.